A backend developer named Tomasz wants his agent's sandbox to reach only his company's own API, yet it still has to install a Python library. His first attempt to create the setup comes back with a 400 error.

He is configuring a Claude Managed Agents environment, the reusable configuration that sessions run in, with limited networking. The launch-your-agent skill's API reference gives this shape:

```json
{"type":"limited","allowed_hosts":["api.example.com","*.example.com"],"allow_mcp_servers":true,"allow_package_managers":true}
```

Both booleans default to false. Entries in `allowed_hosts` are hostnames only, with no scheme, so `api.example.com` is correct and a version with `https://` in front is not. Tomasz's error came from the default: when an environment sets `packages`, limited networking needs `"allow_package_managers":true`, or the create call returns a 400. Adding that field resolves this cause of the failure. The object goes in the `networking` field of the environment's `config`.